After updating, a game developer opens Claude Code and sees messages he hasn't met before: one about a permission rule, one about a plugin, one about his version control.

All three came with Claude Code 2.1.323. The first is a start-up warning for Bash allow rules that put a `*` in a variable's value, such as:

```
Bash(PORT=* npm run dev)
```

The second is a warning shown when a plugin's language server can't start; it names the server and what to check. The third is a one-time startup notice that appears when Perforce settings are found and Perforce mode is off. It names `CLAUDE_CODE_PERFORCE_MODE`, the variable for that mode, so a Perforce user like him learns that it exists.